Documents fetched for retrieval augmented generation (RAG), a technique that pairs information retrieval with text generation, have to go somewhere the language model can use them. They are placed with the text that the model can reference as it writes. That space differs from the large corpus the model was trained on, and material put there lets the model use information beyond its training data. For Claude and other language models, this "working memory" is called the context window.